Keeping the `claude-agent-sdk` package free of heavyweight optional dependencies is the reason the Claude Agent SDK for Python does not ship its S3, Redis and Postgres transcript adapters under `src/`. The project still needs evidence that its storage protocol works for more than the in-memory default, so the test suite imports those adapters and runs them. All three clear every one of the 13 contracts in the conformance suite. These unpackaged implementations of the `SessionStore` protocol, which are reference code and not production code, live in the repository's `examples/` directory.